After a long afternoon studying a router and its six specialists, a consultant needs a short to-do list he can hand to a client as a worked illustration. Which specialists get combined, which get absorbed, and which stay separate?

For the made-up Tamberwick Home support desk in anthropics/single-agent-loop-kit, the answer key (`examples/support-desk/ANSWER-KEY.md`) offers what it calls a reasonable worklist: merge orders and shipping, fold returns, fold account, call diagnostics as a tool, leave claims.

Each step matches one of four verdicts in the key. `orders` and `shipping` get `merge` and are then folded. `returns` and `account` get `fold`, moving into the single agent loop. `diagnostics` gets `as-tool`, becoming one bounded call. `claims` gets `keep`, staying a separate subagent. The key presents this list as reasonable, and a different result can still be right if the eval holds.